Trying to redeem a fallback credit on a Messages API request from a `limited` Claude Managed Agents cloud sandbox plays out differently depending on the mode. With best-effort mode, this particular 400 is not returned, and the normal price applies to a retry that appends no assistant message. Outside that mode, the Claude API rejects the request with status 400, and the message includes `cannot be redeemed from a sandbox with restricted network access; retry without it`. Managed Agents is a beta feature and uses the header `managed-agents-2026-04-01`.